**Q: My agent on the Claude API is expensive to run. Of all the things I could tune, where do I get the most savings?**

Start with prompt caching. In Anthropic's published runs it was the largest single cost lever on every model and benchmark measured, and it cut agent-loop cost several-fold when cache hit rates were high.

The reason is the shape of an agent loop. Every turn resends the system prompt, the tool definitions and all prior turns, so a 40-turn task sends its first turn 40 times. Caching does not stop that resending. It reprices the already-cached part to the model's cache-read rate, a small fraction of the base input price. Treat the measured size as directional, and validate it on your own workload.